**I already have my own HTML email design. Am I stuck with Poptin's templates if I use the Email Campaigns - Automations.app plugin?**

No. According to its listing on the Claude marketplace, Email Campaigns - Automations.app covers both using saved templates and importing custom HTML, so your own design is an option. The listing names several other parts of campaign preparation in Poptin as well: connecting with OAuth, drafting newsletters and promotions, previewing eligible subscribers, building reusable segments, and managing contact properties. Keep in mind that the plugin is instruction-only, which means Poptin has to be connected separately from the plugin.